Five kinds of existing material can feed a document that Claude drafts for you: files, memory, projects, skills, and connected apps. Because Claude can pull from these, there is no empty page to fill from scratch. For example, you might say "Draft this week's status report from my notes and last week's numbers" and let Claude work from that content. Using context already at hand in this way is how Claude Docs produces a first draft.